**If only the teams who opted in know about our key, only their traffic gets retained, correct? We planned to attach it to the default workspace.**

That assumption fails for the default workspace. In a legacy zero data retention (Legacy ZDR) organization on Claude Platform, attaching a customer-managed encryption key (CMEK) to the default workspace means retention there can't be turned off, even for requests from people who didn't choose a workspace. The effect therefore reaches beyond the teams that opted in.

A Legacy ZDR organization can instead put the key on another workspace that it switches to **Standard data retention** (30 days). The remaining workspaces, the default one included, keep Legacy ZDR.